**My Claude eval is too noisy for hill-climbing. Is collecting more inputs the only fix?**

No, there are two routes to the same resolution. One is fifty-plus inputs with a random held-out slice, a randomly chosen portion of the cases set aside from the rest. The other is fewer inputs with more repetitions per case. The arithmetic explains why reps help: the noise floor of a pass rate is about `1/sqrt(n·reps)`, where n is the case count and reps is the number of runs per case, so 50 cases run once and 25 cases run twice both land near ±14 points. Pick a route before you begin hill-climbing (iterating on your Claude app to raise its score), and budget cases and reps together against the gain you want to detect.